Background compaction (beta, Claude Platform) modifies the ordinary compaction loop, in which an application asks for a summary of its history and replaces that history with the returned block, in just two ways. First, the compaction request runs while the conversation continues on its full history. Second, the swap waits until the block arrives. The request itself, the block it returns, the way to continue from the summary, and the handling of a missing summary or an error all carry over from the loop unchanged.